`client.beta.sessions.create` takes three inputs in a GitHub setup for Claude Managed Agents (beta): `agent` receives the ID of an existing agent that declares the GitHub MCP server, `environment_id` receives the environment's ID, and `resources` lists the repository to mount. This Python call clones `https://github.com/org/repo` into `/workspace/repo` using a GitHub token:

```python
session = client.beta.sessions.create(
    agent=agent.id,
    environment_id=environment.id,
    resources=[
        {
            "type": "github_repository",
            "url": "https://github.com/org/repo",
            "mount_path": "/workspace/repo",
            "authorization_token": "ghp_your_github_token",
        },
    ],
)
```